**Where do I start debugging the "256M characters with no newline" error? I can't imagine any of my JSON messages being that big.**

Look first at what is actually connected to stdin. When you run Claude Code with `--input-format stream-json`, each message has to be a single line of JSON that ends in a newline. A run of more than 268,435,456 characters without one usually means the thing feeding `claude -p` doesn't produce stream-json at all. Typical culprits are a binary file or plain log output that was piped in by mistake. The error text names two other possibilities: your producer doesn't end its messages with a newline, or one message alone went over the budget.